**stopReason (Claude on the Amazon Bedrock Converse API)**

`stopReason` is a top-level field in the response that the Amazon Bedrock Converse API returns for Claude. A value of `"tool_use"` means Claude wants to call a tool instead of simply answering with text. Treat that value as the cue to pull the tool information out of the `toolUse` content part and execute the requested function. In Python, with `params` holding the request:

```python
response = client.converse(**params)
wants_tool = response["stopReason"] == "tool_use"
```